**Building a model picker. Which IDs can I offer for structured outputs?**

The models listed as supporting structured outputs on Claude Platform include these, grouped by family:

- Fable: `claude-fable-5-2`, `claude-fable-5-1`, `claude-fable-5`
- Mythos: `claude-mythos-5-2`, `claude-mythos-5-1`, `claude-mythos-5`, `claude-mythos-preview`
- Opus 5.x: `claude-opus-5-6`, `claude-opus-5-5`, `claude-opus-5`
- Sonnet 5.x: `claude-sonnet-5-6`, `claude-sonnet-5-5`, `claude-sonnet-5`
- Haiku 5.x: `claude-haiku-5-5`
- 4.x: `claude-opus-4-8`, `claude-opus-4-7`, `claude-opus-4-6`, `claude-sonnet-4-6`, `claude-opus-4-5-20251101`, `claude-haiku-4-5-20251001`

Support doesn't mean identical behavior. Claude Mythos Preview and models versioned 5.5 or lower differ from later ones in responses, schema rules and complexity limits; for instance, they allow at most 20 tools with `strict: true` per request.